**The `/v1/oauth/token` exchange request**

`https://api.anthropic.com/v1/oauth/token` is the Claude API endpoint that performs a Workload Identity Federation exchange, trading a workload's identity token (a JWT) for an access token. It takes a JSON body. The `grant_type` is `urn:ietf:params:oauth:grant-type:jwt-bearer`, `assertion` holds the JWT, and four fields identify the federation rule, organization, service account and workspace. Below, `$JWT` is a shell variable holding an AWS STS token.

```bash
curl -sS https://api.anthropic.com/v1/oauth/token \
  -H "content-type: application/json" \
  -d @- <<JSON
{
  "grant_type": "urn:ietf:params:oauth:grant-type:jwt-bearer",
  "assertion": "$JWT",
  "federation_rule_id": "fdrl_...",
  "organization_id": "00000000-0000-0000-0000-000000000000",
  "service_account_id": "svac_...",
  "workspace_id": "wrkspc_..."
}
JSON
```